**Our plugin marketplace repo is big and my connection is slow, so Claude Code times out cloning it. I was going to set the timeout variable to 300 for five minutes. Correct?**

Right variable, wrong unit. `CLAUDE_CODE_PLUGIN_GIT_TIMEOUT_MS` is measured in milliseconds, so five minutes is `300000`. It raises the default 120 seconds that Claude Code allows for cloning a marketplace or re-cloning one to update it. In Bash or Zsh:

```bash
export CLAUDE_CODE_PLUGIN_GIT_TIMEOUT_MS=300000
```

In PowerShell:

```powershell
$env:CLAUDE_CODE_PLUGIN_GIT_TIMEOUT_MS = "300000"
```

Retry the add or update from that same shell, where the variable is set.